The `resumption-2026-10-08` beta header enables Resumable Messages on the Claude API, and it's still needed once a fallback has happened. A fallback is the takeover of a refused turn by another model, through a retry with the resumption token or through server-side fallback. Keep the header on later requests, alongside the complete blocks that you send back as received. Don't drop it just because the takeover has finished.